An admin connecting Amplitude to Claude Tag can either hand Claude a pair of keys from an Amplitude project (an API key plus a secret key) or sign in to Amplitude as a user. The key option is labeled **Paste an API key** and is already chosen when the dialog opens, and the other is labeled **Sign in to Amplitude as Claude**. Both appear under **How Claude authenticates** in the **Add a connector** dialog, where the **Continue to Amplitude** button leads to the matching connect form.